**Which deployments should get a slower send rate?**

*I maintain a shared client library for Claude structured outputs with a configurable throttle. When should the default be more conservative for requests with a JSON output schema?*

Slow the pace in three situations, because these requests are more likely to get schema compilation errors (the 429 `rate_limit_error` with code `schema_compilation_rate_limit_exceeded`, or the 529 `overloaded_error`):

1. The request goes through Amazon Bedrock or Claude Models on Google Cloud (Google managed).
2. The calling organization has HIPAA readiness enabled.
3. The workspace uses a customer-managed encryption key.

Don't switch the throttle off for callers who reuse a single schema. The higher likelihood holds in these three cases even when only one schema is ever sent.